**What comes back when I retrieve a service account?**

*Before I write parsing code: what fields should I expect from `GET /v1/organizations/service_accounts/{service_account_id}` in the Claude API?*

The Get Service Account endpoint returns a `ServiceAccount` object, which represents a named non-human identity in your organization. The documented example of a 200 response shows eleven fields:

- `id`, `name`, `description`, `organization_role` and `type`
- `created_at` and `created_by_actor_id`
- `updated_at` and `updated_by_actor_id`
- `archived_at` and `archived_by_actor_id`

In that example, `id` is `svac_01SDCCSbTxrXDpWc1phhtcfK` and `type` is `service_account`. To make the call yourself, authenticate with an OAuth access token that has the `org:admin` scope, since Admin API keys are not accepted.